# Worked Example: Reading "Beta, to Core" for MCP Tasks

A developer is building a Model Context Protocol (MCP) server with operations that take a long time. The MCP Tasks extension, in the `modelcontextprotocol/ext-tasks` repository, addresses this need with asynchronous task execution, including polling, mid-flight input and durable handles. Its stage is listed as "Beta, to Core". The label has two parts.

**"Beta" describes the present.** An extension reaches Beta through an Extensions Track SEP, a SEP being a proposal in the MCP project. Any protocol change is still permitted at this stage, though breaking changes are expected to be rare and are documented. Real usage is welcome, so the developer can build on MCP Tasks while watching for documented breaks.

**"To Core" describes the intent.** Every Beta extension states where it intends to go, Stable or Core. MCP Tasks names the core specification. That destination may change during Beta, so the developer shouldn't treat promotion as certain.

**What can happen next.** The general path begins at Experimental and runs through Beta, a step that is skipped only if the Core Maintainers waive it by a recorded vote. Two exits lead out of Beta. The extension becomes Stable, or a Standards Track SEP promotes it into the core specification. Becoming Stable doesn't close the other route, because a Stable extension can be promoted later.

**Where the files go.** Under the lifecycle layout, a specification sits in `specification/experimental/`, `specification/beta/` or `specification/stable/` according to its stage, and moves to `specification/archived/` once it is promoted to core or ends. Older repositories haven't all adopted this layout yet, so the developer should confirm the current stage in the tables on the MCP Extensions Overview page.